`async_tools` is a field of the session create request in Claude Managed Agents (beta). Setting it to `{"type": "enabled"}` turns on async tools for that session, which let the agent keep working and respond to messages while its tool calls run. The field is named `asyncTools` in the Java and PHP SDKs and `AsyncTools` in C# and Go. In Python, with an existing agent and environment:

```python
session = client.beta.sessions.create(
    agent=agent.id,
    environment_id=environment.id,
    async_tools={"type": "enabled"},
)
```